The Create tool belongs to the Splice MCP Server, which is listed on the Claude marketplace. Its job is to build stacks, which are groups of sounds that complement each other. Splice's listing says these stacks can inspire a music creator's next project, and the tool sits among the server's discovery and ideation tools.